**Where Claude Platform companies declare organization use and PHI processing**

After approval for Enterprise Frontier Safeguards, which is in beta, a Claude Platform company answers two questions per organization: how it is used, and whether it processes protected health information (PHI). Those prompts live in the Verification Portal at portal.anthropic.com. The path runs through **Programs**, then **Enterprise Frontier Safeguards**, then the setup button displayed there. Its label can vary, and **Finish setup** is one example.